The scope `read:compliance_activities` is all that a Compliance Access Key needs for an audit pipeline that only consumes the Activity Feed of Claude's Compliance API. How many organizations appear in the results depends on the key's coverage. In a Claude Enterprise tenant, a key that covers the parent organization (the one that centralizes identity, SSO, and SCIM) reads events for the parent and for all linked organizations beneath it.